**Which cloud keys remain usable under a CVP grant**

A short-term Amazon Bedrock API key stays acceptable if it expires within 12 hours or within the Bedrock session's length, whichever comes sooner. IAM user access key pairs on Bedrock are not allowed. On Google Vertex, a service account JSON key file that has been downloaded is prohibited, while Azure AI Foundry customers may use neither API keys nor exported service principal client secrets or certificates. These per-platform limits come from the Credential Management requirement of Anthropic's Cyber Verification Program, binding on Red Team Access and on Defense Access by December 15, 2026.